A retired machinist keeps the text on his iPhone set large. The chore list Claude made for his Home Screen shows fewer items than he expected, and its red and green markers look alike to him.

The first behavior is how custom widgets in Claude for iOS (beta on the Pro, Max, and Ultra plans) respond to text settings. If the device's text size is above the default, widget text gets larger where it has room. At accessibility text sizes, a large widget shows less content in larger text, which explains the shorter list.

The colors can be fixed by request. When colors in a widget are hard to tell apart, he can ask Claude to add words or symbols. He can make that request in the chat where he made the widget, for example asking for the word "Done" beside finished chores.